**Developing the MCP Inspector's own web interface**

Contributors who are changing the MCP Inspector itself, as opposed to testing an MCP server with it, can have the web client run through the Vite dev server. An ordinary launch uses the pre-built bundle. Swapping the bundle for Vite takes one web-only flag, `--dev`, passed to the `mcp-inspector` launcher, which forwards it to the web client. The CLI and TUI clients have no such flag.